Every tool in TreppMCP, Trepp's connector on the Claude marketplace, shares a consistent schema and common identifiers. The identifiers link property, loan and securitization data together. Trepp attributes two results to this design: multi-step workflows compose naturally, and results reconcile across domains. The listing presents the design under the heading "Built to grow."